Expertise about a particular tool, its complex configuration or its best practices can be packaged as a separate skill in a Claude Code plugin. A `docker` skill might pair its `SKILL.md` with a `references/` folder, a `kubernetes` skill with an `examples/` folder, and a `terraform` skill with a `scripts/` folder. These three examples come from `component-patterns.md` in Anthropic's plugin-structure skill, which calls the approach tool-based organization.